Two engineers at a logistics startup ran Claude all day and kept hitting the usage ceiling on their basic seats, so their manager wanted to know what the heavier tier would cost. On the Claude Team plan that tier is the premium seat. With Anthropic's January 28, 2026 update, a premium seat costs $100 per month with the annual discount, or $125 per month billed monthly. The annual discount on premium seats was new in that update. Paying annually therefore saves $25 per seat each month. A premium seat includes five times the usage of a standard Team seat, which at the same date cost $20 per month annually or $25 monthly.